**Five misconceptions about fallback credit billing**

Fallback credit is a Claude Platform beta, requested with the header `fallback-credit-2026-07-01` on supported models such as `claude-fable-5-2`. A refusal carries a credit token, and a retry on a fallback model redeems it so that cached tokens are billed as cache reads and not as cache writes. Several assumptions about its reach are wrong.

**"The credit cancels the cost of the refusal."** It doesn't refund the refused request. Server tools that ran before the refusal aren't refunded either.

**"The partial answer that I send back is discounted too."** A partial response included in the retry is billed as normal input.

**"Then starting over is just as cheap as continuing."** Continuing is the recommended choice when it's possible. The fallback model has to write only the rest of the answer, and server tools that already finished aren't billed a second time.

**"The credit is worth whatever write price I choose to compare it with."** The credit values the cache at the 5-minute write price, so savings estimates should start from that rate.

**"I can apply the token after the fact."** No later adjustment exists for a retry that was served at the normal price. The opposite case costs nothing: when the API rejects a retry, that retry isn't billed.

For an agent that ran server tools, wrote part of a report and was then refused, the practical result is this. The earlier tool runs aren't refunded, the partial report counts as normal input on the retry, and the discount applies to the tokens that the refused request read from its cache.